**For a scorecard across channels, Automations.app's ads plugin just adds up whatever spend and results each platform reports into one total, doesn't it?**

No. The ads-cross-channel-scorecard skill in the Ads Reporting & Optimization - Automations.app plugin is more specific about its inputs. Its instruction to Claude reads: "Use deduplicated comparable spend plus source-labeled outcomes." Spend has to be deduplicated and comparable, and outcomes have to carry a label showing which source they came from. Automations.app intends the skill for cases where building a cross-channel scorecard is the primary task, and it belongs to the plugin's set of 18 read-only skills.